`/v1/agents`, `/v1/sessions` and `/v1/environments` are the three endpoints to which the data handling rules of Claude Managed Agents apply. Under those rules the beta feature is not eligible for HIPAA, a status shared by all Managed Agents sub-features. It is also not eligible for zero data retention (ZDR), apart from self-hosted Managed Agents under Legacy ZDR.